**Worked example: a contractor's profile in the grant-rfp-writer skill**

Okonkwo Mechanical is a made-up contractor that bids on public-facility HVAC work. The grant-rfp-writer skill in Anthropic's Small Business plugin uses it to illustrate one of two shapes of organization profile, the record of an applicant that the skill's later steps read.

**Emphasis.** Because Okonkwo is a contractor, its profile leans on NAICS codes, bonding capacity, past performance on comparable contracts, licensed staff and set-aside certifications. The material that wins for it is past performance on jobs of similar size and similar scope. A nonprofit such as the skill's other made-up example, Riverbend Literacy Council, would instead stress program outcomes, 501(c)(3) status, board composition, audit and foundation relationships, and would win with outcome data and a credible theory of change.

**Certifications.** Any set-aside certification that Okonkwo holds goes into what the skill calls the highest-leverage field. Certifications shrink the eligible universe to something a small organization can compete in, and the skill places the realistic wins in set-aside solicitations.

**Past bids.** Each earlier proposal is indexed by funder or agency, opportunity title and number, date, amount requested and outcome, plus the score or debrief if one exists. Suppose a lost bid came back with a debrief scoring past performance 12 of 40. The skill considers such a loss more instructive than a win, since it says exactly what to rebuild. It observes that most organizations file a loss and never reread it.

**Expiry dates.** Each registration, insurance, audit and certification expiry goes on the calendar with at least 60 days of lead time. The skill warns that otherwise-winning bids have ended when an expired SAM registration surfaced on submission day.